**More charts make a metrics write-up more convincing, right? Why would I cap Claude at two?**

Extra charts tend to turn the write-up into a dashboard dump. Setting a chart limit in your Claude Cowork prompt, with wording like "the two charts that prove it", keeps the output to the visuals that carry the argument. For a "what happened and why" narrative, those two are the before/after chart, which shows that the metric moved, and the segment split, which shows the group behind the move. Claude writes the chart images back to your working folder along with the narrative, so the reader gets the explanation and just the evidence that supports it.